`wait_20261101` is the type of the wait tool used with async tools on Claude Platform, the feature for running slow tools in the background. It is declared as an entry in the tools list for the Messages API, with the name `wait` and a `max_wait_seconds` field:

```python
{"type": "wait_20261101", "name": "wait", "max_wait_seconds": 600}
```

The value 600 is the one that Anthropic's async tool loop tutorial chooses. Claude's calls to this tool are known as wait calls.